**Comparison: three skills in Microsoft Clarity Skills - Automations.app and the distinctions they keep**

Three of the Agent Skills in Microsoft Clarity Skills - Automations.app, a Claude marketplace plugin for Microsoft Clarity website behavior data, are described partly by what they keep apart. The descriptions below come from the plugin's listing.

| Skill | What it works from | What it does | What it keeps distinct |
|---|---|---|---|
| `clarity-click-heatmaps` | Aggregate Clarity click heatmaps and element-level click distributions | Interprets them | Clicks from users, and clicks from conversions |
| `clarity-accessibility` | Behavior signals | Turns them into accessibility review hypotheses | Analytics clues from direct accessibility testing |
| `clarity-ga4-comparison` | Separate sanitized GA4 and Clarity aggregates | Compares them | Sessions, attribution, coverage and conversion metrics |

The heatmap skill's boundary concerns the unit being counted. When it reads how clicks are distributed across page elements, `clarity-click-heatmaps` does not treat the clicks as users or as conversions.

For the accessibility skill, the boundary concerns the strength of the evidence. Its output is a set of hypotheses for review, and `clarity-accessibility` does not present a clue from analytics as if it were a direct accessibility test.

The GA4 skill draws its line between two data sets. GA4 figures and Clarity figures come in as separate sanitized aggregates, and `clarity-ga4-comparison` compares them without conflating sessions, attribution, coverage or conversion metrics.